An engineer at a machinery manufacturer is building an assistant that digs through years of maintenance notes, running search after search until it can explain a fault. She picked Claude Opus 4.7 and wonders how hard to let it work at the start.

Claude Opus 4.7's recommended starting effort level for this job is `xhigh`. Effort is the Messages API setting for how many tokens Claude spends on a response. `xhigh` is the suggested entry point for coding, for agentic work, and for exploratory tasks: repeated tool calling, detailed web search and knowledge-base search. The API default for this model is `high`, so she has to request `xhigh` explicitly. In the Python SDK, she passes this to `client.messages.create`:

```python
output_config={"effort": "xhigh"}
```

She should plan for meaningfully higher token usage than `high` would produce.